# Questions and answers: the time limits in Claude Code Remote Control

Remote Control keeps a Claude Code session on your machine reachable from claude.ai/code and the Claude mobile app. Four durations come up when something stalls.

**What happens at three minutes?**
That is the longest Claude Code retries HTTP 403 answers on an interactive session that is already connected. Such refusals come from something between your machine and Anthropic's servers, and can follow a VPN or network change. Past three minutes the session disconnects, with a reason that names either a network edge or a proxy, VPN, or firewall on your own network.

**What happens at five minutes?**
Some forwarded dialogs close by default, such as the model-choice prompt displayed after a safety refusal, and Claude Code continues with the no-action default of that dialog. Permission prompts and `AskUserQuestion` questions are exempt and wait for your answer. On Claude Code v2.1.224 or later, `dialogExpiry` adjusts the deadline or turns it off.

**Can that deadline cost me a request?**
Yes. If the Fable usage-credits consent prompt closes unanswered at the `dialogExpiry` deadline, Claude Code ends the turn without sending the request.

**What happens at roughly 10 minutes?**
In server mode, an awake machine that can't reach the network for about that long causes Claude Code to give up. The `claude remote-control` process exits, and you have to restart the server.

**What does the 30-minute message mean?**
An interactive session whose presence heartbeats keep failing disconnects with `could not reach the Remote Control server for about 30 minutes`. Running `/remote-control` connects it again.